**Q: I assumed Zoom Whiteboard MCP has one generic generator, and I'd use it for both meeting recaps and strategy boards. Is that correct?**

No, Zoom Whiteboard MCP has a dedicated tool for each of those cases. `create_a_whiteboard_for_meeting_summary` generates a whiteboard from meeting-summary style input, and `create_a_whiteboard_for_strategy_analysis` generates a whiteboard for strategy-analysis content. They sit alongside the general `create_a_whiteboard` tool in the catalog.

The Zoom plugin, a partner-built plugin in Anthropic's knowledge-work-plugins repository, lists both specialized tools as available on the Whiteboard MCP surface. Its guide says to validate their request schema before use, so confirm the expected request for each tool before calling it.